**Q: My `/invention-intake` screen came back PURSUE, so I can go ahead and start writing claims?**

No. In the ip-legal plugin from Anthropic's claude-for-legal repository, the `/invention-intake` skill gives one of three verdicts: PURSUE (the disclosure passes the initial screen and warrants a prior-art search and attorney review), INVESTIGATE (more information or specialist review is needed), or DECLINE. For users whose role is non-lawyer, the notice that closes the memo addresses this exact situation: "If this screen says PURSUE or INVESTIGATE, your next step is not to file or draft claims; it is to share this memo (and the underlying disclosure) with patent counsel." Hand patent counsel two things, the memo and the invention disclosure it was based on.